Nadia runs a small IT services firm that looks after security for a few dozen local businesses. Her team tracks those clients in Guardz, and she does much of her writing and planning in Claude. She wonders whether the two can be connected so that she no longer has to copy findings from one window into the other.

The Claude marketplace lists a plugin called Guardz, at claude.com/marketplace/plugins/guardz, that brings clients' Guardz security data into Claude. Its listing describes the purpose in one line: "Prioritize client security risks, investigate incidents and prepare client updates with live Guardz data". Those three jobs match Nadia's week: deciding which risks come first, looking into incidents and telling clients what was found. To get the plugin, she opens that page and selects "Add to Claude", which opens in a new tab.